**Comparing Claude with other models without rewriting an evaluation script**

Suppose an evaluation script already sends its prompts through an official OpenAI SDK, and the goal is to see how Claude answers the same prompts. Rewriting the script is unnecessary, because a handful of edits lets it call the Claude API instead. What makes this possible is Anthropic's OpenAI SDK compatibility layer. Model comparison is the kind of work it was mainly built for, and most long-term or production use cases fall outside what it is considered ready for.